A student teacher placed in a fourth-grade classroom has to introduce Westward Expansion and is unsure how much original historical writing nine-year-olds can handle. For grades 3–5, the social studies reference of Anthropic's `k12-lesson-plan-creation` skill (repository anthropics/k12-teacher-skills) gives Claude specific guidance. Background knowledge can be a short informational text in the Lexile 600–850 range or a teacher-led mini-lecture. Students do work with primary sources, but accessible ones with some scaffolding, such as sentence-level glosses that explain hard vocabulary; the guidance notes that photographs and short documents work well. Unlike in K–2, where questions are first discussed orally, analysis questions at this level are simply answered in writing. The lesson uses 5–6 vocabulary words, and students interact with those words before they read the primary sources, so her plan schedules the word work ahead of the documents.